**Q: I set `inference.metadata.user_id` on two self-hosted Claude Managed Agents servers. The one on the Claude API sends my value, but the one on Amazon Bedrock doesn't. What did I misconfigure?**

Nothing; that's the expected result. The setting replaces the default `cma-server` label with an identifier that you choose, but only on calls where the server sends the `metadata.user_id` body field.

Those are calls to the Claude API, to Microsoft Foundry, and to a model gateway that accepts the same requests as the Claude API. The server never sends the field to Amazon Bedrock, to Claude Models on Google Cloud (Google managed), or to a gateway that takes another request format, so your identifier doesn't appear on those calls.